**Two of us disagree. With the "your own CA" option on a Claude Enterprise MCP tunnel, my teammate says the CA key ends up in the deployment. I say it stays with us because we made it. Who's right?**

Your teammate. Under "your own CA", you create the certificate authority (CA) and an Owner adds it in claude.ai, but the CA key is in the deployment. The tunnel stack's setup component issues and renews the server certificate for the stack's proxy.

If the key must stay out of the deployment, pick "your own server certificate". That option keeps the CA key in your own certificate system, and issuing and renewing the server certificate becomes your task.